During a product launch, Kenji, who leads a support team, asks Claude in Slack to summarize new threads in the launch channel every ten minutes. Claude declines the schedule, and he suspects he phrased it badly.

The wording was fine; the frequency was the problem. In Claude Tag, a scheduled job (one kind of routine, or standing work that runs on a schedule in a channel) can run at most once an hour. Claude declines any schedule that runs more often, so a ten-minute or thirty-minute interval is refused.

Kenji can set the job up at the hourly limit or at a longer interval:

```text
@Claude every hour, read the open threads in this channel and post a one-line status per item.
```

An interval such as every two hours also fits within the limit.